An amateur astronomy network stacks telescope exposures with an agent. Some volunteers keep a process running on the observatory computer, while the central team launches a throwaway container per night of data. Both groups ask how frames get in and finished images get out.

Both run the sandboxes of self-hosted Claude Managed Agents themselves. No API serves the working directory where the agent keeps its files, so they move files directly.

On the observatory computer, which is a worker that you start, copy the frames into the working directory before sending the message, then read the stacked image from that same directory afterward.

For a container that you start for each session, stage that session's frames in a directory and mount it as the working directory. Collect the results after the container exits.